Quotes from a lawn-care company's estimating app sometimes take ages to fail. The Python backend wraps its Claude API call in `except Exception` and tries five more times, even when the request lacks `max_tokens` and cannot succeed.

A single broad catch throws away the per-status distinction that the Anthropic SDK's exception classes provide. Rate limits (429), statuses of 500 or higher and network failures are retryable, while other 4xx errors are not. Each category that gets different handling needs its own clause:

```python
try:
    msg = client.messages.create(...)
except anthropic.RateLimitError:       # 429: back off and retry
    ...
except anthropic.InternalServerError:  # >=500: retry
    ...
except anthropic.APIStatusError as e:  # remaining 4xx: do not retry
    print(e.status_code, e.message)
except anthropic.APIConnectionError:   # network: retry
    ...
```

A 429 caused by a monthly spend cap is not retryable. The SDK also retries 429 and 5xx responses automatically, adjustable with `max_retries`.